**Telling Claude API failures apart in Rust**

A Rust program calling the Claude API often needs to know whether a request timed out or was rejected by the API. Searching the error message for certain words is the wrong way to decide. The `anthropic` crate offers typed values for this purpose. First match the enum variant, then, for API errors, read the category from `kind()`. The enum is `anthropic::CallError`, with variants such as `Api` and `Timeout`.

```rust
match client.messages().create(params).await {
    Ok(message) => println!("{}", message.text()),
    Err(CallError::Timeout(error)) => eprintln!("Timed out: {error}"),
    Err(error) => return Err(error.into()),
}
```